For an hour, Sofia has talked through a database migration plan with Claude Code, settling table names and the order of steps. She then invokes a skill marked `context: fork` to write the migration, expecting it to carry on from everything agreed. The result ignores every decision.

The name misled her. A skill with `context: fork` doesn't run in a fork of the current conversation. It starts a new subagent that receives the skill content as its prompt and has no view of the conversation history. A fork of the conversation is a different thing: it hands the subagent everything discussed so far.

Because the migration depends on that hour of discussion, Sofia should fork the conversation instead of using `context: fork`. The frontmatter option suits tasks whose instructions are complete inside `SKILL.md`.